**`role: "system"` for a value that changed during a tool loop**

A `role: "system"` message can deliver an updated value to Claude in the middle of a tool loop, provided the value comes from the operator, the developer running the application, and not from the end user. It replaces a text block in the user message and goes after the user message holding the tool results:

```json
{
  "role": "system",
  "content": "The target branch is now release-4."
}
```

The model has to accept mid-conversation system messages. On Claude Sonnet 5.5, operator instructions that come after every tool result can still be ignored.